The Zoom Video SDK and the Zoom Meeting SDK create sessions differently, as the `build-zoom-video-sdk-app` skill in the partner-built Zoom plugin for Claude lays out. The Video SDK requires no pre-creation: a session starts when the first participant joins with a topic, which is any string the developer defines, and scheduling does not apply because sessions are ad-hoc. The Meeting SDK requires creating the meeting via API first. Participants then join an existing meeting ID obtained from the API, and meetings can be scheduled.